**How to Read the Output of the cash-flow-snapshot Skill**

This guide follows the worked example for cash-flow-snapshot, a skill in Anthropic's Small Business plugin. All figures are sample data. Step 6 of the skill gives a chat summary, which opens like this:

```
Cash Flow Snapshot — Apr 23 → Jul 21, 2026
Sources: QuickBooks, PayPal

              Expected    Low        High
30-day net:   +USD 600      −USD 5,928    +USD 7,128
60-day net:   +USD 2,320    +USD 1,670    +USD 2,970
90-day net:   USD 0         —          —
```

1. **Check the header.** It states the date range and the data sources.
2. **Read the three rows.** They come from the Step 4 forecast, which uses windows of 0–30, 31–60 and 61–90 days. Step 4 shows expected inflows, expected outflows, net, and a low and high figure for each window. The summary keeps the expected, low and high net.
3. **Review the flagged risks** listed below the rows. The sample has two.
4. **Find the confidence band.** The sample reports ±28%. This is `band_pct`, the weighted average standard deviation of customers' payment lag (days paid after the due date) divided by their weighted average mean lag: 3.6 / 12.7 days. It expresses historical payment variance across the three sample customers.
5. **Note the closing disclaimer.** The summary says the forecast is not a substitute for accounting advice and should be verified with your bookkeeper before making financing decisions.
6. **Open the workbook.** The example also outputs an XLSX file with a dated name, `cash-flow-snapshot-2026-04-23.xlsx` in the sample, holding Summary, Detail and Risks sheets.